**New to this, so bear with me. When I fetch a "user profile" from the Claude API, is that my own developer account info? And does it always describe one person?**

It describes the people or organizations that your platform serves. `GET /v1/user_profiles/{user_profile_id}`, the Get User Profile endpoint in the beta part of the Claude API reference, returns a `BetaUserProfile` object. That object is a record of an entity that a platform serves through the API.

The entity doesn't have to be an individual. It can be an end-user of the platform's product, or it can be a whole company to which the platform resells Claude access. A returned profile might show `"entity_type": "business"` under `external_user_details`, for instance.